**Reviewing a colleague's Agent Skill tomorrow. Named anti-patterns to scan for?**

Two are worth a dedicated pass.

1. **Windows-style file paths.** Look for backslashes, as in `scripts\helper.py`. The path should read `scripts/helper.py`, because forward slashes work across all platforms and backslashes cause errors on Unix systems.
2. **Too many options.** Look for places where Claude is handed a menu of approaches, such as "You can use pypdf, or pdfplumber, or PyMuPDF, or pdf2image, or...". Lists like that are confusing. The fix is a single default with an escape hatch, which is one alternative named for a special case.

The path rule always applies, even for authors on Windows. The options rule has an exception: multiple approaches can be presented when that is necessary.